Shirin, a mobile developer, notices that Claude Code sometimes shows a diff of changed files after a shell command in her Git repository and sometimes shows none. It seems to depend on the permission mode she is using.

That matches the default of the `bashEditDiffEnabled` setting (Claude Code v2.1.269 or later). While the key is unset, Claude Code records file changes in auto mode and `bypassPermissions` mode when it directs Claude to edit files through Bash. To record them in every permission mode, she sets it in `~/.claude/settings.json`:

```json
{
  "bashEditDiffEnabled": true
}
```

For a single session, the `CLAUDE_CODE_BASH_EDIT_DIFF` environment variable takes precedence over the key. The recorded list can also include files that another program or Bash call changed while the command ran.